# Troubleshooting: sessions stay queued while the environment reads Healthy

**Applies to:** Claude Code self-hosted environments, in public beta on Team and Enterprise plans, where runners on your infrastructure pick up cloud sessions.

**Symptom:** Sessions wait in the queue, yet the **Cloud environments** page shows the environment as **Healthy**.

**Possible cause:** The runner registers with the environment before some of its startup steps run, such as `--configure-git` and the Anthropic git proxy's credential setup. When one of those steps fails, the process exits, but the environment can go on listing that runner for a few minutes. The page then looks fine while no runner is picking up work.

**Check whether your supervisor is restarting the runner.**

On Docker or Docker Compose with `restart: always`, read the restart count, replacing `<container>` with the container's name:

```bash
docker inspect --format '{{.RestartCount}}' <container>
```

A number that keeps climbing means Docker keeps restarting the runner. Docker waits longer before each restart of a container that keeps exiting, up to a ceiling.

On Kubernetes, read the last run's output from one pod of the runner Deployment:

```bash
kubectl logs --previous -n claude-runners deploy/claude-runner
```

If that run failed to start, its `[runner:fatal]` or `error:` line is among the last lines. Put a pod's name in place of `deploy/claude-runner` to read a different pod's last run.

**Resolution:** A runner that exits seconds after it starts, in the same way each time, is in a failed start: it can't run with the configuration or host it was given. Shortening the restart delay won't clear it. Read the line the runner printed and fix what it names.